**Why the written-consent skill will not start from a blank template**

The `written-consent` skill belongs to the corporate-legal plugin in Anthropic's claude-for-legal repository. It drafts unanimous written consents (UWCs), documents by which all members of a board or committee adopt resolutions in lieu of a meeting. It reads its context from the `## Board & Secretary` section of the practice profile at `~/.claude/plugins/config/claude-for-legal/corporate-legal/CLAUDE.md`. Five items come from there: the location of the consents repository, the house resolution language, the state of incorporation (for notice requirements), the board composition (for the signatory list), and the scope of written consents with any limits.

A no-precedent hard stop applies when two conditions hold together. No consents repository is configured, and no seed consent has been supplied. A seed counts if it was uploaded in the session, or if the Consent format section references it with resolution, recital and authorisation language extracted from that specific document. With both missing, the skill tells Claude to stop before drafting: no Step 1 intake, no generic template, no filler format.

The skill's stated reason is that a consent drafted without the house format "will need more correction than it saves." Resolution language, recital depth, authorisation boilerplate and signature-block conventions all carry house-specific choices. It calls a draft attempted without precedent the highest-rework-to-value output it can produce.

Two responses lift the stop. The user can paste or upload any recent UWC from the company, in any category, and Claude is to extract its format but not its substance. Or the user can say "draft from a generic template anyway — I'll adjust the formalities myself." That choice has to be explicit and is never inferred. It suits only someone who will rework the resolution language, recital style and authorisation block by hand before circulation.